**Cursor pagination in the Claude Files API**

Cursor pagination is how the Claude Files API list endpoint splits up a long list of files. Each response includes a `next_page` value, the cursor, and sending that value back as the `page` parameter of the following request fetches the next page. In the Python SDK, `client.files.list()` returns the first page only; the SDK's auto-pagination helpers are there for the pages after it.

```python
client = anthropic.Anthropic()
files = client.files.list()  # first page
print(files)
```